A manufacturer's org-chart tool matches Claude Academy course records to employees by email. The developer's Python code reads the address from every record with no check, since every record he has seen so far described a person.

In the Admin API's enrollments list for Claude Enterprise organizations without HIPAA readiness enabled, each enrollment (one member's record in one course) has an `actor`. An actor of type `user_actor` carries `user_id` and `email_address`. Anthropic can add other types of actor, so the code should test the type before touching the remaining fields:

```python
client = anthropic.Anthropic()

enrollments = client.organization.academy.enrollments.list(
    order_by="updated_at", order="asc", limit=1000
)

for enrollment in enrollments:
    if enrollment.actor.type == "user_actor":
        print(enrollment.actor.user_id, enrollment.actor.email_address)
```

With this check, the Python SDK loop skips any actor type that the tool doesn't know.